An automation consultant wants machine-readable data about what each of Claude's actions returned, and she has been searching assistant messages for it without success. The Claude Agent SDK puts that data on the user side of the stream. Claude Code delivers each tool's structured output in the `tool_use_result` field of the user message that carries the tool's `tool_result` block. The field belongs to the message, not to the block, so her TypeScript loop reads both:

```typescript
if (message.type === "user" && Array.isArray(message.message.content)) {
  for (const block of message.message.content) {
    if (block.type === "tool_result") {
      console.log(block.tool_use_id, message.tool_use_result);
    }
  }
}
```

The `tool_use_id` identifies the earlier `tool_use` call that the output answers. As one example, `TaskCreate`, the tool that adds a todo, returns `{ task: { id, subject, description? } }` there. In Python, that `TaskCreate` output is a plain dict of the same shape.